Notability Learn, the Claude-powered study layer in the Notability note-taking app, showed higher retention among its users in an April 2026 cohort. Of Learn users, 85% returned the following week, compared with a 58% baseline. At week eight, 57% were still active, versus 37% across all Notability users. Senior Engineer Matt Todd cautioned that students who reach for Learn are already more motivated than the average note-opener.